A coffee roaster's wholesale portal calls Claude through Amazon Bedrock (bedrock-runtime). Baristas ask it about brew ratios, and the developer wants answers that name the roast sheet they draw on. An agent product was the first idea.

The right building block is the `search_result` content block, which carries each sheet's text with a `source` and a `title`. On this platform it is listed for the Messages API only, with all models and no Managed Agents entry. Three other platforms have the same listing: Amazon Bedrock, Microsoft Foundry and Claude Models on Google Cloud (Google managed).

So the portal uses the Messages API. It can place the sheets in the user message or return them from a custom tool, with `citations.enabled` set to `true` on all of them. A `tool_result` containing one `search_result` must contain only `search_result` blocks, or a validation error follows.